How much of a city council transcript analyzer has to be rebuilt for Claude Fable 5.2? On Claude Opus 5 it loads a year of meetings into one request, calls a vote-lookup tool, produces long digests and adjusts its instructions partway through a chat. The developer has blocked out a week to write a chunking layer, just in case.

That layer isn't needed. Claude Fable 5.2 uses the same Messages API and tool use patterns as Claude Opus 5. The 1M token context window and the 128k max output tokens carry over. So does support for mid-conversation system messages, the `role: "system"` messages sent partway through a conversation.

The limits carry over as well: Claude Opus 5's restrictions on prefill and sampling parameters still apply on Claude Fable 5.2. The week is better spent on the real differences, such as always-on thinking and the 400 error for forced `tool_choice`.